**Q: Am I right that /risk-score in PagerDuty's plugin only checks whether my service has an open incident right now?**

No, the check for active incidents is just one of its steps. In the PagerDuty Pre-Commit Risk Score plugin, the `/risk-score` command does four things. It maps your repo to a PagerDuty service, checks that service for active incidents, analyzes 90 days of incident history, and identifies correlations between the areas of code you are changing and the areas that have caused past incidents. So the command considers the recent past as well as the present, and it relates that history to the specific changes you are about to commit. The plugin needs a PagerDuty API key.